# Changing Claude Code settings remotely with arguments

When a Claude Code session is driven through Remote Control, which links claude.ai/code and the Claude mobile app to a session on your machine, many settings commands take their value on the same line as the command.

Five commands share the basic pattern: `/model`, `/effort`, `/fast`, `/color`, and `/rename`. In the terminal, `/model` has a picker and `/effort` has a slider; from mobile and web, the argument does that job. (`/fast on` has an exception: sessions in server mode or the Desktop app use the **Fast mode** switch at claude.ai/code.)

```text
/model sonnet
/effort high
/autocompact 500k
/advisor opus
/output-style concise
/focus on
```

The last four lines depend on the Claude Code version. `/autocompact` accepts a window size from v2.1.221. `/advisor` accepts a model from v2.1.260, and `/advisor off` switches the advisor off.

`/output-style` works remotely from v2.1.269, taking a style name or, with no argument, listing the styles. Mobile and web reach only the built-in styles, so a custom style has to be selected in the session itself.

`/focus` works remotely from v2.1.281. It takes `on` or `off`, and without an argument it toggles the focus view. Either way the change lasts for the current session alone, and your saved selection stays as it was.

`/config` follows the argument pattern in the mobile app only. There, `key=value` sets a setting and a bare `/config` lists the keys available to set. On the web the same command opens **Settings > Code**.